**Q: My Claude Code skill does a deploy, so I don't want Claude starting it unprompted. I set `user-invocable: false` for that, right?**

That setting does the opposite. With `user-invocable: false`, only Claude can invoke the skill, which is meant for background knowledge. For a skill with side effects such as deploy or send, put `disable-model-invocation: true` in the `SKILL.md` frontmatter so that only the user can invoke it. The claude-automation-recommender skills reference lays out the three cases:

| Setting | User can invoke | Claude can invoke | Use for |
|---|---|---|---|
| (default) | Yes | Yes | General-purpose skills |
| `disable-model-invocation: true` | Yes | No | Side effects (deploy, send) |
| `user-invocable: false` | No | Yes | Background knowledge |

With neither field set, both you and Claude can invoke the skill.